**Strict effort adherence in Claude Sonnet 5**

Claude Sonnet 5 follows the effort parameter strictly, and most of all at the low end. Effort is the Claude API setting that trades intelligence against token spend. At `low` and `medium`, the model limits its work to what was asked and does not go beyond the request. That behavior benefits latency and cost. It also brings some risk of under-thinking when a moderately complex task runs at `low` effort.